**For AppRole login to HashiCorp Vault, do I paste the secret ID into my self-hosted Claude Managed Agents config next to the role ID?**

Only the role ID goes in as a value. With `secret_store.type: hashicorp_vault`, the `approle` method requires `secret_store.approle.role_id` (`CMA_SECRET_STORE__APPROLE__ROLE_ID`), the ID of the AppRole role that the server logs in as. It also requires `secret_store.approle.secret_id_file` (`CMA_SECRET_STORE__APPROLE__SECRET_ID_FILE`), which is the path of a file containing the role's `secret_id`.

`secret_store.approle.mount_path` says where Vault mounts the AppRole login method and defaults to `approle`. AppRole must be the only login method you set. With placeholder values:

```yaml
secret_store:
  type: hashicorp_vault
  prefix: cma/
  address: https://vault.example.com
  approle:
    role_id: my-role-id
    secret_id_file: /etc/cma/secret-id
```